Risk Profile Evaluation, Phase 4 of the Risk Assessment and Assumption Analysis skill in Anthropic's Bio-Research plugin, lists four green lights, its favorable signs in a project's risk profile. Early Go/No-Go means the highest-risk assumption is testable in under 6 months. Multiple Candidates means the project can succeed with several different outcomes. Graceful Degradation means that if assumption X fails, assumption Y provides an alternative path. Risk Distribution means the high-risk assumptions are balanced across the timeline.